Before handing a Claude Code plugin to colleagues, Olu, a build engineer, opens each file and reads it for typos. He wants a command that gives a pass or fail result he can use in a script.

`claude plugin validate <path>`, run in the shell, does that job. It checks the plugin's manifest, `plugin.json`, along with the frontmatter of every skill, agent, and command file:

```bash
claude plugin validate ./my-first-plugin
```

On `Validation passed` the command exits `0`, which Olu's script can test. To make warnings count as failures too, he adds `--strict`:

```bash
claude plugin validate ./my-first-plugin --strict
```

The same command is also the first check to run when a change to a plugin doesn't show up in a session.